**Headers of Get User Profile**

`anthropic-version`, `anthropic-beta` and `anthropic-workspace-id` are the three headers listed for Get User Profile, the beta Claude API endpoint at `GET /v1/user_profiles/{user_profile_id}` that fetches a user profile by ID. All three are marked optional. Both `anthropic-version` and `anthropic-workspace-id` take a string, while `anthropic-beta` takes an array of `AnthropicBeta` values. A version header in a curl request looks like this:

```bash
-H 'anthropic-version: 2026-10-21'
```